Niteshift, a cloud agent platform listed in the Claude Marketplace, says that two things power its platform: Claude and the Claude Code harness. By Niteshift's account, relying on them lets the company concentrate on its own part, which is providing a reliable cloud dev environment. It says the purpose of that environment is to remove the bottlenecks for its customers' agents.